Grain deliveries at a farm cooperative are keyed into a desktop scale program by an agent that runs on Amazon Bedrock and calls the InvokeModel API. The developer wants to move it to Claude Sonnet 5.5 before harvest without rewriting the click handler.

On Amazon Bedrock she can keep it. Claude Fable 5.2, Claude Mythos 5.2, Claude Opus 5.5, Claude Sonnet 5.5, and Claude Haiku 5.5 also accept `computer_20251124` there, the earlier beta version of Claude's computer use tool, with the `computer-use-2025-11-24` beta header. This allowance is stated for Bedrock; on the Claude API, Claude Opus 5.5 takes only `computer_toolset_20260801` and answers earlier versions with a 400 error.

With InvokeModel (`bedrock-runtime`), the value is not sent as a header. It goes in the `anthropic_beta` array of the request body:

```json
{
  "anthropic_beta": ["computer-use-2025-11-24"]
}
```